**I copied my `credentials->create` call, renamed it to `update`, and realized nothing says which credential to change. How do the IDs get passed in PHP?**

The signatures differ. In the Claude Managed Agents beta, creating a vault credential identifies only the vault, through the named argument `vaultID`. Updating one puts the credential's own ID first, positionally, and then `vaultID`. Updating a session resource follows the same pattern: the resource ID first, then `sessionID`.

```php
$credential = $client->beta->vaults->credentials->create(
    vaultID: $vault->id,
    displayName: "Alice's Slack",
    auth: $auth,
);

$client->beta->vaults->credentials->update(
    $credential->id,
    vaultID: $vault->id,
    auth: $newAuth,
);

$client->beta->sessions->resources->update(
    $repoResourceId,
    sessionID: $session->id,
    authorizationToken: 'ghp_your_new_github_token',
);
```